**I keep everything in version control and don't love point-and-click setups. Can I see the raw request behind what I configure in the Console agent builder?**

You can watch it as you work. While you configure a Claude Managed Agents agent in the Claude Console's visual builder, the Console shows the equivalent API request. The builder walks through the model and system prompt, MCP servers, tools, and skills, and once you are satisfied with the configuration you copy the displayed request into your code. That lets you experiment visually and still end up with an API request to keep in your repository. The builder is in beta on every model, and Managed Agents requires the beta header `managed-agents-2026-04-01`.